**The whitespace limit on prefills**

The whitespace limit applies to Claude 4.5 and earlier models, the ones that accept a prefill (an `assistant` message the developer writes and places last in `messages`) while they aren't retired. If the prefill's text ends with whitespace, the Messages API returns a 400 error whose `message` says what caused it.

```python
{"role": "assistant", "content": "The answer is "}   # ends with a space: 400 error
{"role": "assistant", "content": "The answer is ("}  # no trailing whitespace
```